One automatic action per saved request is the limit that keeps a person from getting stuck in a redirect loop while signing up with Claude from a connector (beta). The action is either an immediate redirect to Claude's approval page through your sign-in request, or an optional page of yours that comes first and holds one button with an allowed phrase. What triggers it, for a logged-out person, is `idp_hint=claude` on the authorization request that Claude sent to your server.